**Deeper reasoning on hard tickets: what do I turn up?**

*Our support triage uses extended thinking on the Claude API. I assumed effort was the dial, so I raised it for tricky tickets, but the thinking looks no different. What am I missing?*

Under extended thinking, the dial for thinking depth is `budget_tokens`. If adjusting effort leaves the thinking unchanged, change the budget instead. Keep the new value at 1,024 or more, and below `max_tokens` unless interleaved thinking is in effect.

On Claude Opus 4.5, effort still matters: it shapes the whole response, and it works together with the budget. One caution before varying the budget: hold it steady within a single conversation, because a mid-conversation change makes cached messages miss.